**Q: There seem to be a lot of ways to get Claude through AWS, and honestly I'm a bit lost. How do companies usually pick, and do we have to commit to just one?**

You don't have to commit to one, since customers can combine options as their needs change. According to Anthropic, many companies choose based on who will work with Claude: developers building products or employees doing everyday work. They also consider whether they want AWS or Anthropic to operate the service.

For developers, Claude on Amazon Bedrock is AWS's own service, while Claude Platform on AWS is operated by Anthropic. For employees, the options include Claude Enterprise in AWS Marketplace and Claude Desktop on Amazon Bedrock.